**Resuming at the cost of the cap**

Sometimes getting a paused Claude Managed Agents (beta) session moving again means giving up its spend limit for good. Once a budgeted session's usage includes a model that has no list price, the platform cannot measure its spend and refuses any change to the cap, however high the new figure. Sending `"budget": null` in a session update resumes the work, but a removed session budget cannot be re-added, so the rest of the run is uncapped. A session paused this way shows a `stop_reason` of `budget_reached`.